**Logged responses stop partway through**

Andre reviews Claude Code sessions in his company's log store and finds that long model responses end in a truncation marker at around 60 KB. His backend accepts much larger values.

The cutoff is Claude Code's telemetry content limit, set by `CLAUDE_CODE_OTEL_CONTENT_MAX_LENGTH`. It caps content-bearing OpenTelemetry attributes such as model responses, tool content, system prompts and raw API bodies. The length is counted in UTF-16 code units and includes the truncation marker. The default is 61440, or 60 KB, sized for backends that cap attribute values at 64 KB.

```bash
export CLAUDE_CODE_OTEL_CONTENT_MAX_LENGTH=262144
```

Raising it is appropriate only when the backend accepts larger values, as Andre's does. Lowering it cuts telemetry volume. If an OpenTelemetry SDK limit such as `OTEL_ATTRIBUTE_VALUE_LENGTH_LIMIT` is set lower, Claude Code truncates at that smaller value.